**Q: I'm filling in `terraform.tfvars` for Claude apps gateway on AWS and don't want to miss anything. Which values do I set?**

A: For the module in `examples/gateway/aws/terraform` of anthropics/claude-code, set `region`, `vpc_id`, `private_subnet_ids`, `corporate_cidr`, `acm_certificate_arn`, `image_tag` and `oidc_client_secret`.

`acm_certificate_arn` identifies the certificate for the host in `gateway.yaml`'s `public_url`, and the ALB's HTTPS listener serves it. `image_tag` is set after you build and push the image.

`oidc_client_secret` is required. Terraform creates the secret and its version from that value, and the ECS tasks inject `latest` of the secret when they start. If the secret has no version, the tasks fail with `ResourceInitializationError`.